**Accepted values of `depth`**

`depth` is a parameter of the list memories call for a Claude Managed Agents memory store (beta). It sets how far results extend beneath `path_prefix`, the directory being listed.

| `depth` | Result |
| --- | --- |
| omitted or `0` | whole subtree |
| `1` | immediate children only |
| any other value | `400` error |

In Python, this call returns only the top level of the store:

```python
page = client.beta.memory_stores.memories.list(store.id, path_prefix="/", depth=1)
```